The `audience` setting makes an Anthropic federation rule refuse Google identity tokens that were minted for other consumers. It sits in the rule's `match` block, which Workload Identity Federation (WIF) applies before exchanging a Google Cloud token for a Claude API access token. Its value has to be exactly the audience the workload asks the metadata server for. Given the request below, the rule needs `"audience": "https://api.anthropic.com"`.

```text
GET http://metadata.google.internal/computeMetadata/v1/instance/service-accounts/default/identity?audience=https://api.anthropic.com&format=full
Metadata-Flavor: Google
```